# How the `messages` list grows in a manual Python browser loop

Without the tool runner, an agent built on the beta browser toolset in the Anthropic Python SDK keeps its own conversation history. The list begins with a single user message, and every completed turn adds two entries.

In this code, `client` is an `Anthropic` client and `browser` is an open driver, the object that operates the browser.

```python
from anthropic.types.beta import BetaMessageParam

MAX_TURNS = 10

messages: list[BetaMessageParam] = [{"role": "user", "content": "Open example.com"}]
for _ in range(MAX_TURNS):
    response = client.beta.messages.create(
        model="claude-opus-5-6",
        max_tokens=1024,
        tools=[browser],
        messages=messages,
    )
    messages.append({"role": "assistant", "content": response.content})
    calls = [
        block
        for block in response.content
        if block.type == "tool_use" and block.toolset_name == browser.toolset_name
    ]
    if not calls:
        break
    results = []  # fill with one tool_result block per call
    messages.append({"role": "user", "content": results})
```

**First entry: the assistant message.** It holds `response.content` whole, not just the filtered calls. The request that produced it goes through the beta Messages API with a limit of 1024 output tokens.

**Second entry: one user message.** Its `content` is the list of `tool_result` blocks for the turn. Results of calls that ran and replies to calls that were skipped after a failure share this one message.

Between the two appends sits the filter. A `tool_use` block belongs to this driver when its `toolset_name` field equals `browser.toolset_name`. The TypeScript SDK spells the driver property `browser.toolsetName`, while the block's field remains `toolset_name`.

The history stops growing in one of two situations. When a response has no `tool_use` block for the driver's toolset, the loop breaks right after the assistant entry. Otherwise it ends once ten requests, the `MAX_TURNS` cap, have been sent, and the last entry is then a user message of results.